**So I've got my Zoom Team Chat bot running on my laptop, and obviously Zoom can't reach localhost. What's the usual trick while I'm still developing?**

The build-zoom-team-chat-app skill, from the Zoom plugin in Anthropic's knowledge-work-plugins repository, uses ngrok for local development. Install ngrok with npm, then expose the local server, which in the skill's example is on port 4000:

```bash
npm install -g ngrok
ngrok http 4000
```

ngrok gives you an HTTPS URL. Add your handler's path, such as `/webhook`, and enter the result as the Bot Endpoint URL in the Zoom Marketplace. The skill's example of a finished value is `https://abc123.ngrok.io/webhook`. Production setups are treated separately, in the skill's Deployment Guide.